**What if the second look in pr-review-crew turns up nothing new?**

The agent should return an empty list. The `prompts/again.md` file in the pull request review crew of anthropics/claude-quickstarts asks the reviewing agent to go over its review once more, and it sets the reporting rule in two sentences:

```text
Report only findings that are not in your earlier answers. An empty list is right if there are none.
```

Findings that the agent already gave in its earlier answers are left out of the second report. When the extra pass finds nothing beyond those, the prompt counts an empty list as the right answer.